**Can I hand out year-long tokens from my Claude Desktop bootstrap server, and give users 10 minutes to approve?**

Neither will take effect as written. In device-code mode, where the bootstrap server (the endpoint that returns each user's configuration) also acts as the authorization server, Claude Desktop applies its own bounds:

- **Token lifetime:** the lifetime you return is limited to between 5 minutes and 30 days, so a year is out of range.
- **Grant timeout:** the device-code grant times out after 5 minutes, which is the time the user has to approve.
- **Polling interval:** the gap between polls of your `token_endpoint` is limited to between 1 and 30 seconds.